A comic-book lettering app keeps two Claude workspaces, and its developer runs one query per workspace, then merges the results to see how much a single model was used across both.

One request to the Usage and Cost Analytics API on Claude Platform (beta) covers it. Values within one filter combine with OR, and different filters combine with AND. In a query string, write each filter in bracket notation and repeat it for each value, up to 100 values per filter:

```text
models[]=claude-opus-5-6&workspace_ids[]=FIRST_WORKSPACE_ID&workspace_ids[]=SECOND_WORKSPACE_ID
```

This matches usage of `claude-opus-5-6` in either workspace. Grouping isn't required, so without `group_by[]` or `time_bucket_width` the response is one combined total. Most dimensions you can group by have a matching list filter like these. Send the `anthropic-beta: analytics-usage-cost-2026-08-24` and `anthropic-version` headers on the request.